# Code review: wrappers on a Claude Code self-hosted runner

A pull request updates a self-hosted runner to Claude Code 2.1.341 (December 9, 2026) but leaves two wrapper scripts untouched. The first stands in for `git`:

```sh
#!/bin/sh
case "$1" in
  clone|fetch|checkout) exec /usr/bin/git "$@" ;;
  *) echo "blocked: $1" >&2; exit 1 ;;
esac
```

**Comment 1.** This allowlist is too short. Version 2.1.341 changed the git commands that start a session, and a `git` wrapper must permit the new ones. The release named `symbolic-ref`, `for-each-ref`, `version` and fetches into `refs/worktree/` as examples. The first three hit the `blocked` branch here, and any additional check on fetch targets must accept `refs/worktree/`.

The second script launches Claude Code:

```sh
#!/bin/sh
exec env -i PATH="$PATH" HOME="$HOME" claude
```

**Comment 2.** The script discards its arguments and clears the environment. Since 2.1.341, sessions with very long tool lists start differently: the wrapper must pass on `--session-args-file`, `--sdk-url` and `CLAUDE_CONFIG_DIR`. Forward `"$@"` and keep that variable. Also confirm that the `claude` on this PATH is 2.1.341 or newer, which the change requires.

**Comment 3.** The same release added tools for checking this rollout: the `--health-host 127.0.0.1` option, a `/readyz` page on the orchestrator, and metrics for refused model requests and for how sessions are released. It also added startup warnings for hooks that can't run and for host config that can't be read, so attach the runner's startup output to this pull request.